**Q: Our company uses SSO, yet every few weeks the Code tab in Claude Desktop shows a "Sign in again to continue" card. Shouldn't single sign-on prevent that? Is something misconfigured?**

Probably not. The Claude Desktop app shows that card when a local, WSL, or SSH session in the Code tab needs a new saved sign-in and you haven't signed in recently. For those session types, being asked up to about once a month is routine, and it happens with or without single sign-on (SSO).

That frequency applies to each account and organization on each computer. A repeat request within three weeks for the same account, organization, and computer is the point at which to check your Claude Desktop version.